Priya, a portfolio manager trying a new tool on her desk, wants to know what to type after the command name and where the reasoning behind the analysis comes from. She is looking at `/research-equity` in the LSEG Financial Analytics Plugin, a partner-built plugin in Anthropic's financial-services GitHub repository. Its argument hint shows the expected input:

```
<ticker e.g. AAPL> [period e.g. FY2024-FY2026]
```

The ticker comes first and is required, while the period, a span of fiscal years, is optional. A request following the hint's own examples looks like this:

```
/research-equity AAPL FY2024-FY2026
```

For domain knowledge on fundamental analysis and estimate interpretation, the command points to the plugin's **equity-research** skill. In this plugin, each command is backed by a corresponding skill, and equity-research is the one behind `/research-equity`.